A site reliability engineer is adding a lookup of her team's private-network link to an automated Terraform pipeline. She tries an Anthropic API key, and it is rejected. A colleague suggests signing in from the command line instead, and she wonders whether that will help.

It will not. For the `anthropic_beta_tunnel` data source in the Anthropic Terraform provider, which reads an MCP tunnel (the link that lets Anthropic reach MCP servers inside a private network), the API refuses both API keys and `ant auth login` logins. The credential to use is a workload identity federation token, and it must carry one of two scopes: `workspace:manage_tunnels` or `org:admin`. Either scope satisfies the requirement. Her fix is to run the pipeline with a workload identity federation token that has one of them.